**Rejecting repeated tokens and handling unknown claims from Claude**

Refusing an identity token whose `jti` has appeared before is permitted, because Claude never reuses one: each grant brings a newly issued token with its own `jti`. Unfamiliar claims call for different treatment, since extra opaque claims may be present and should simply be ignored. Permissions are yours to set, for instance by reading the last part of `sub`, which holds the ID of the requesting agent (Claude's identity in a single Slack channel). These rules apply to any OAuth 2.0 server set up as a Claude Tag authorization server connection.